**What the Haiku coding block tells an executor about timing**

In the advisor tool (beta, header `advisor-tool-2026-03-01`, tool type `advisor_20260301` in the Messages API), a faster executor model does the work and consults a higher-intelligence advisor model mid-generation. Claude Haiku 4.5 follows the tool's default guidance conservatively. That restraint suits research and lookup work, where a low call rate is appropriate. On coding it sacrifices quality, because an early consult there is reliably worth its cost. Anthropic's alternative system prompt block for Haiku coding workloads spells out when to call.

The block first explains the mechanism:

```text
Consult a stronger reviewer who sees your full conversation transcript.

No parameters. When you call advisor(), your entire history (task, every tool call and result) is automatically forwarded. The advisor sees exactly what you've done.
```

It then separates orientation from substantive work. Finding files, fetching a source and seeing what is there come first. The advisor call follows, ahead of writing, editing, settling on an interpretation, building on an assumption or declaring an answer. Being stuck, or weighing a change of approach, also calls for a consult.

The closing consult has an ordering rule. When the executor believes it has finished, it writes the file, saves the result or commits the change, and only then calls the advisor. The call takes time, and if the session ends during it, a durable result persists while an unwritten one does not.

Frequency depends on the task. Anything longer than a few steps gets at least two calls, one before committing to an approach and one before declaring done. Short reactive tasks, where freshly read tool output dictates the next action, need no repeated calls, since most of the advisor's value arrives on the first call, before the approach crystallizes.